A backend developer at a logistics firm is updating a script that calls Claude. He needs to move it to a different model, stream the responses and count tokens, and he wants those details looked up before any code changes.

The claude-api skill in the Document Skills plugin, listed in the Claude marketplace, is a reference for the Claude API and the Anthropic SDK. It covers model IDs, pricing, parameters, streaming, tool use, MCP, agents, caching, token counting and model migration. His three jobs correspond to model migration, streaming and token counting.

The skill's description also fixes the order of work. Its trigger, the instruction that says when to use the skill, reads "TRIGGER — read BEFORE opening the target file". For the developer's script, that instruction tells Claude to read claude-api first and open the file second.